**Connecting a `ClaudeSDKClient` before using it**

Methods on the Python Claude Agent SDK's `ClaudeSDKClient` need a live connection. You can establish one explicitly as the first call on the client:

```python
client = ClaudeSDKClient()
await client.connect()
```

Writing `async with ClaudeSDKClient() as client:` does the same job, since entering the block connects. Code that skips this step, or that keeps using a client once it has disconnected, fails with a `CLIConnectionError` that reads `Not connected. Call connect() first.`